Midway through generating, a faster Claude model may benefit from a plan, or from a correction to the direction it has taken. Claude Platform allows that model, called the executor, to consult a more capable one, called the advisor, while generation is still under way. The feature that makes this consultation possible is the advisor tool.